A sales-coaching platform calls Claude Models on Google Cloud (Google managed) from one project shared by forty customers. Two tasks sit on different people's desks: an engineer is connecting the project to Anthropic, and an executive is reviewing Anthropic's terms for zero data retention (ZDR) because one customer applied for it. Both assume that only this customer would be affected.

The two tasks interact. On Claude Models on Google Cloud (Google managed), linking a project in Anthropic's Verification Portal can give every end customer in that project ZDR once the platform's company accepts ZDR terms. Here, that could be all forty.

The platform also can't unlink the project itself afterward. The engineer and the executive should settle whether project-wide ZDR is acceptable before the link is made.